# Handover memo: taking over our Compliance API integration

You are inheriting the scripts that call Anthropic's Compliance API for our Claude Enterprise tenant. Security, legal, and compliance teams use this API for three jobs: auditing Claude activity, retrieving or deleting content, and feeding events into downstream tooling.

**How the tenant is arranged.** At the top is one parent organization, the container that centralizes identity. Two kinds of organization link to it. In claude.ai organizations people chat and store content, and in Claude Console organizations they manage Claude API workloads. Our Compliance Access Key covers the parent, so the directory endpoints return organizations, users, roles, and groups from every linked organization, whichever kind it is.

**What else we can read.** As a Claude Enterprise customer we can see the effective settings in force for each organization. The chat, file, and project endpoints return the underlying chats, files, and projects from claude.ai organizations. Note the boundary: the Activity Feed is open to Claude Console customers as well as Claude Enterprise customers, but the content endpoints (chats, files, projects, project attachments, and sessions) serve only Claude Enterprise data.

**What every request looks like.** With a Compliance Access Key or an Admin API key, the host is `https://api.anthropic.com` and the path begins with `/v1/compliance/`. The key travels in `x-api-key`, and `anthropic-version` goes on each request without exception. In cURL:

```bash
curl --fail-with-body -sS \
  "https://api.anthropic.com/v1/compliance/activities?limit=1" \
  -H "x-api-key: $ANTHROPIC_COMPLIANCE_ACCESS_KEY" \
  -H "anthropic-version: 2026-10-21"
```

That call reads the Activity Feed and works with a key that has the `read:compliance_activities` scope.